**Incident review: invoice work that bypassed the cheap worker (Claude Managed Agents, beta, Python SDK)**

**Setup.** A coordinator agent on `claude-opus-5-6` used a `multiagent_20261001` block. Its roster, `subagents.predefined_agents`, held an `extractor` agent on a cheaper model and a `{"type": "self"}` entry. Dynamic workflows were on.

**Symptom.** Extraction ran on the coordinator's model, and a session-level model override changed nothing on the extractor.

**Finding 1: inline agents were allowed.** `subagents.inline_agents` had been omitted, and it is on by default. The coordinator could therefore delegate to agents of its own definition in addition to the roster. Such agents run on the coordinator's model and hold all of its tools.

**Finding 2: workflow runs were not tied to the extractor.** Only `subagents` named the worker. Holding runs to chosen workers requires configuring the `workflows` member too.

**Finding 3: the override had a narrower reach than assumed.** A session created with `agent_with_overrides` changes the coordinator and its `self` copies. An agent rostered by ID, like the extractor, always keeps its as-created configuration.

**Fix to the `multiagent` block:**

```python
{
    "type": "multiagent_20261001",
    "subagents": {"type": "enabled",
                  "predefined_agents": [extractor.id],
                  "inline_agents": {"type": "disabled"}},
    "workflows": {"type": "enabled",
                  "predefined_agents": [extractor.id],
                  "inline_agents": {"type": "disabled"}},
}
```

The team also dropped the `self` entry, and it now chooses the extractor's model in the extractor's own config.

**Fix to session creation.** Workflows stayed on, so every session gets a budget:

```python
session = client.beta.sessions.create(
    agent=orchestrator.id, environment_id=env.id, async_tools={"type": "enabled"},
    budget={"type": "limit", "max_list_cost": {"amount": "2500", "currency": "USD"}},
)
```

The amount is counted in cents, which makes this limit $25. This block type is unavailable on Amazon Bedrock, where only `coordinator` is accepted.